When a teacher asks for a differentiated science lesson without naming any particular learner needs, the top of the resulting plan says so: "UDL defaults applied — CER sentence supports and vocabulary support across all tiers." (UDL is Universal Design for Learning; CER stands for Claim / Evidence / Reasoning.) Needs that the teacher did give are described there instead. Above that line sit the word-for-word Performance Expectation, grade, duration and an anchoring phenomenon stated in a single sentence. This header belongs to the integrated teacher plan template in the science reference file of `k12-lesson-differentiation`, a skill in Anthropic's anthropics/k12-teacher-skills repository on GitHub.